**I load Claude's JSON into a CSV by taking the values in sequence, and after moving to Claude Sonnet 5.6 some columns are swapped. Bug?**

This is expected behavior: in a structured output from Claude Sonnet 5.6, fields might not follow the order in your schema. Look each value up by its key, then write the columns in your own order. Check two more spots while you're in that code. Take the JSON from the last `text` block of the response, since an earlier block can contain unfinished JSON. If you use the Python or TypeScript SDK, also wrap `client.messages.parse()` in error handling, because it can raise a JSON error.